A construction firm's cloud administrator keeps a spreadsheet of every outside party that can take on a role in the firm's AWS account. The firm now holds the bucket for a Claude-based site-report writer, and one row is empty: who may act as the role that handles transcripts?

The trust policy of `anthropic-efs-${RoleDigest}-transcripts`, in the Enterprise Frontier Safeguards (EFS) CloudFormation template for a customer-held Amazon S3 bucket, answers it. The caller must be a role in AWS account `804820989669`, belong to Anthropic's AWS organization, carry a name matching `anthropic-storage-broker-*`, and have no IAM path. Its session must also set one of three source identities, the labels naming a session's purpose:

```yaml
sts:SourceIdentity: [anthropic-efs-transcripts, anthropic-efs-transcripts-removal, anthropic-efs-transcripts-check]
```
```yaml
ArnLike: {"aws:PrincipalArn": "arn:aws:iam::804820989669:role/anthropic-storage-broker-*"}
ArnNotLike: {"aws:PrincipalArn": "arn:aws:iam::804820989669:role/*/*"}
```

The `ArnNotLike` line is what excludes roles under a path.